# Troubleshooting: Anthropic support has no report of your Claude Desktop crash

**Applies to:** Claude Desktop on third-party (3P), the app deployed with an inference provider that your organization configures.

**Symptom:** The app crashed or failed, and Anthropic support can't locate a matching report.

**Cause 1: support can't tie reports to you.** Essential telemetry (crash reports, error stack traces, performance timings) carries an organization ID. Set `deploymentOrganizationUuid` so that support can find what you report.

**Cause 2: essential telemetry is disabled.** With `disableEssentialTelemetry` at `true`, you are on a manual support model, and no crash or error reports from your devices reach Anthropic. Anthropic advises keeping the category enabled through initial rollout.

**Cause 3: your data terms block the reports.** In Claude Desktop 20.3155.0 or later, an app configured by the Enterprise Admin Console holds reports locally until a user signs in and Anthropic tells it the organization's data terms. It deletes them unsent if any of these holds:

- The organization is HIPAA-ready.
- It has zero data retention, or a non-default retention period for data that Anthropic stores. Console retention periods for chats, tasks, and Code sessions on the device don't count.
- It manages its own encryption keys, or is approved to add them.
- Its data is stored outside the US.

The single exception is a report about a failed start that occurs before the app has read the terms for the first time.

**Cause 4: someone relied on Send feedback.** In Code sessions, **Send feedback** writes a report to a file and doesn't transmit it to Anthropic. From version 20.3155.0, setting `disableNonessentialTelemetry` to `true` removes it and the `/feedback` command.

**Fix for causes 2 and 3:** collect application logs from the affected devices yourself and send them to Anthropic.